**Q: What goes inside an MCP toolset entry when I define a Bedrock agent with Anthropic's Terraform provider?**

A `tools.mcp_toolset` entry in `anthropic_beta_bedrock_agent`, the resource for a Managed Agents agent on Amazon Bedrock, has three optional attributes. `mcp_server_name` names the MCP server. `default_config` is the default configuration for all tools from that server. `configs` is a list of per-tool configuration overrides.

Each item in `configs` requires a `name` and may set `enabled` and `permission_policy`, both of which override the `default_config` setting.

```terraform
tools = [{
  mcp_toolset = {
    mcp_server_name = "example-server"
    default_config  = { enabled = false }
    configs         = [{ name = "example_tool", enabled = true }]
  }
}]
```

The value of `mcp_server_name` must match a server name from the `mcp_servers` array.